An operations lead at an advisory firm is asked to approve a market data add-on for colleagues who use Claude. One line on his review form asks who already relies on the provider.

For Twelve Data, the answer comes from its Claude marketplace listing, which states: "Twelve Data is used by thousands of developers, quant researchers, and financial professionals worldwide." Quant researchers are people who study markets with mathematical and statistical methods. The statement names three groups of users and gives the scale as "thousands". On the form, the lead can quote the sentence and attribute it to the listing, since it is the listing's own claim. He can add what the product is: a connector that gives Claude access to global financial market data, with real-time prices, 100+ technical indicators and fundamentals for stocks, forex, crypto and ETFs.